A data engineer needs to pull 300 export files of 2 GB each from the company's archive connector and isn't sure Claude can handle the volume. The limits for files exchanged with a managed MCP server in Claude Desktop on 3P depend on the version and the session.

In 19.56994.0 or later, each file Claude sends can be up to 499 MB, or less for Gmail, Google Drive, and Microsoft 365. Each file Claude saves can be up to 500 MB.

In 20.12914.0 or later, a Code session allows more: Claude can save up to 1,000 files from one call, each up to 5 GB and together up to 50 GB. The engineer's 2 GB files fit in a Code session on that version, but 600 GB exceeds the total for one call, so she needs several calls.